A city orchestra's librarian has a script in which Claude Opus 5.5 checks out instrument parts in a desktop rental program. The script quits when it spots the word "done" in Claude's reply, so it stops early on some jobs and hangs on others.

The computer use tool on the Claude API (`computer_toolset_20260801`) offers a structural signal. Claude requests actions through member tool calls: `tool_use` blocks named after an action such as `screenshot` or `left_click`, carrying `"toolset_name": "computer"`. The agent loop, which is the repeating exchange between the application and Claude, should look for those blocks. If a response has at least one, the application carries out the actions, sends back a `tool_result` for each, and asks again. The first response with no member tool calls finishes the loop. The developer can delete the word search and test for that condition.